**A 429 that the Java client did not retry**

Rate-limit responses (429 Too Many Requests) are normally retried by the Anthropic Java SDK, so a single attempt with no follow-up can look surprising. One explanation lies in the response headers. If the Claude API response says `false` in the header that governs retrying, the SDK obeys it and disregards the status; a value of `true` is obeyed in the same way. That header is `x-should-retry`.